Deploy with Docker Compose and Deploy with Helm are the production paths for an MCP tunnel on Claude Platform, where the feature is in research preview. The former is a hardened deployment on a single host, usable with programmatic access or without it. The latter targets Kubernetes and manages credentials automatically. The quickstart also uses Docker Compose, but its setup provisions credentials manually and is meant as the shortest route to local testing.